**Q: No acceptance-rate field anywhere in the Claude Code Analytics API response. Am I supposed to derive it?**

Yes. Records give you counts of the proposals that users accepted and rejected, under `tool_actions`, for the Edit, MultiEdit, Write, and NotebookEdit tools. The rate is `accepted / (accepted + rejected)`, calculated for each tool type. An edit tool showing 45 accepted and 5 rejected works out to 45 / 50, or 90 percent. An actor can have several records per day, so sum the counts before dividing, as this Python function does:

```python
def acceptance_rate(records, tool):
    accepted = sum(r["tool_actions"][tool]["accepted"] for r in records)
    rejected = sum(r["tool_actions"][tool]["rejected"] for r in records)
    total = accepted + rejected
    return accepted / total if total else None
```

Pass `edit_tool`, `multi_edit_tool`, `write_tool`, or `notebook_edit_tool` as `tool`.